**Q: Checking my notes: in Claude Code 2.1.332, `sonnet` moved to Sonnet 5.5 on Google Cloud and Foundry, but not on Bedrock?**

Your notes are correct. Claude Code 2.1.332 changed the `sonnet` model alias to Sonnet 5.5 on Google Cloud's Agent Platform and on Microsoft Foundry, while `sonnet` on Amazon Bedrock stayed at Sonnet 4.5. Foundry's `opus` alias moved to Opus 5.5 in the same release.

That version also made Sonnet 5.5 the default model on Microsoft Foundry. Foundry users were told to deploy `claude-sonnet-5-5`, or to set `ANTHROPIC_DEFAULT_SONNET_MODEL` to a model they had deployed. The later 2.1.354 release changed the Foundry default again, to Sonnet 5.6.